**Q: My MCP server returns -32602 whenever a caller passes a bad argument value to one of my tools. It's literally "invalid params", so that's right, isn't it?**

Not under Model Context Protocol (MCP) 2026-07-28. Invalid tool arguments are reported as tool execution errors, with `isError` set to true, and not as the JSON-RPC error `-32602`.

For tools, `InvalidParamsError` (`-32602`) covers two cases. The first is an unknown tool name:

```json
{
  "code": -32602,
  "message": "Unknown tool: invalid_tool_name"
}
```

The second is a request that does not satisfy the `CallToolRequest` schema, such as a `tools/call` request whose `arguments` member isn't an object:

```json
{
  "code": -32602,
  "message": "Invalid params for tools/call: 'arguments' must be an object"
}
```

Keep `-32602` for those two situations, and move your bad-argument handling to a tool execution error.